**I've edited brand copy for years, and text written to satisfy a style guide line by line tends to read stiffly. What does Tribe AI's Brand Voice plugin say about how strictly to apply guidelines?**

The plugin's brand-voice-enforcement skill, which checks content against a company's brand guidelines in Claude Cowork, counts that stiffness as an error. Among its common enforcement mistakes it lists "Rigid enforcement over natural flow". Its position is that brand guidelines are principles, not a checklist to be ticked off. The finished content should feel natural to a reader and should not seem mechanically assembled. When the skill finds a voice attribute missing, it likewise says to find a natural place to express it.